A `session.status_idle` event means that the agent in a Claude Managed Agents (beta) session has nothing more to do. The session emits it, and a Python client reading the session's event stream (`stream` below) can stop on it:

```python
for event in stream:
    if event.type == "session.status_idle":
        break
```

This replaces the decision that a Messages API loop makes for itself, such as exiting when `stop_reason` is `"end_turn"`.